`Workflow` is the tool that Claude calls to launch a dynamic workflow, passing it a complete JavaScript orchestration script that the runtime executes in the background. In the Claude Agent SDK, tools listed in `allowed_tools` are auto-approved, so `Workflow` belongs on that list. The SDK has no interactive permission prompts; tool calls follow the permission rules you configure. The tool needs Claude Code v2.1.154 or later, bundled with the Python `claude-agent-sdk` 0.2.90 and up.